The first request worked: a developer on a planetarium's show-scheduling software defined her reviewer and got back `agent_abc123`. Nothing is being reviewed yet, though, and she is unsure what to send next.

The next step in Claude Managed Agents is a session, which can be started only once its agent exists. Over raw HTTP:

```bash
curl -X POST https://api.anthropic.com/v1/sessions \
  -H "Content-Type: application/json" \
  -H "x-api-key: $ANTHROPIC_API_KEY" \
  -H "anthropic-version: 2026-10-21" \
  -H "anthropic-beta: managed-agents-2026-04-01" \
  -d '{
    "agent": { "type": "agent", "id": "agent_abc123", "version": 1 },
    "environment_id": "env_abc123",
    "async_tools": { "type": "enabled" },
    "title": "Code review session",
    "resources": [
      {
        "type": "github_repository",
        "url": "https://github.com/owner/repo",
        "mount_path": "/workspace/repo",
        "authorization_token": "ghp_...",
        "checkout": { "type": "branch", "name": "feature-branch" }
      }
    ]
  }'
```

The body has five top-level keys. `agent` refers to her reviewer by ID and version, `environment_id` names the environment, `async_tools` is set to enabled, `title` labels the session, and `resources` mounts the GitHub repository on the branch under review. The `anthropic-beta` header shown is the Managed Agents beta header.